**`claude auto-mode reset`**

`claude auto-mode reset` is a command added in Claude Code 2.1.212. It restores the default auto-mode configuration. Before it does so, it shows a confirmation prompt, and passing `--yes` skips that prompt. The first line below asks for confirmation, and the second does not:

```bash
claude auto-mode reset
claude auto-mode reset --yes
```